`aiplatform.eu.rep.googleapis.com` and `aiplatform.us.rep.googleapis.com` are the hosts that Claude Code uses for multi-region locations on Google Cloud's Agent Platform (formerly Vertex AI). Claude Code picks the correct hostname itself, based on the form of the `CLOUD_ML_REGION` environment variable. That variable may hold `global`, a multi-region location such as `eu` or `us`, or a specific region such as `us-east5`, and each form gets its matching host.